**Five minutes, same organization, same workspace**

A retry sent to Claude Opus 4.8 six minutes after a Claude Fable 5 classifier block is too late for the cache-read credit, and one sent from another workspace or organization does not qualify either. The window is 5 minutes from the blocked request, and Opus 4.8 is the only valid target model. These limits apply to the `fallback_credit_token`, the value in the blocked response's `stop_details` that client-side fallback redeems.